`models[]`, `products[]`, `user_ids[]` and `slack_channel_ids[]` are optional filters on `GET /v1/organizations/analytics/usage_report`, the legacy Claude Enterprise token usage endpoint. `models[]` lists the models to include and defaults to all models. `products[]` lists product surfaces and defaults to all products. `user_ids[]` selects specific users by tagged user ID, and `slack_channel_ids[]` selects usage that originated in specific Slack channels. Each array parameter of the endpoint accepts at most 100 items. The angle brackets below mark placeholders.

```http
GET /v1/organizations/analytics/usage_report?starting_at=2026-03-01T00:00:00Z&models[]=<model>&user_ids[]=<tagged_user_id>
```